Mei administers her company's cloud setup, where Claude is reached with AWS credentials. A colleague sends her a command for stopping a memory-cleanup job, but it uses an Anthropic API key and a host that her setup doesn't use.

On Claude Platform on AWS, the job is a dream from the research-preview Dreams API, and canceling it uses a regional host with a SigV4-signed request:

```bash
curl https://aws-external-anthropic.$AWS_REGION.api.aws/v1/dreams/$DREAM_ID/cancel \
    -X POST \
    -H 'anthropic-version: 2026-10-21' \
    -H 'anthropic-beta: dreaming-2026-04-21' \
    --aws-sigv4 "aws:amz:$AWS_REGION:aws-external-anthropic" \
    --user "$AWS_ACCESS_KEY_ID:$AWS_SECRET_ACCESS_KEY" \
    -H "x-amz-security-token: $AWS_SESSION_TOKEN" \
    -H "anthropic-workspace-id: $ANTHROPIC_AWS_WORKSPACE_ID"
```

The access key pair goes in `--user`, the session token in `x-amz-security-token`, and the workspace in `anthropic-workspace-id`. Mei's region appears in both the URL and the signing string. The call stops a `pending` or `running` dream; one that is `completed` or `failed` returns a 400 error.